An equity researcher who spends his days in public company filings wants a number from an outside party before trusting a vendor's word. Anthropic cited two benchmarks from Vals AI in its February 5, 2026 announcement. The first, Finance Agent, is an external benchmark that evaluates models on research of SEC filings of public companies. Anthropic reported that Claude Opus 4.6 was state-of-the-art on it at 60.7%, a 5.47% improvement from Claude Opus 4.5. The second is TaxEval, also by Vals AI, where Anthropic reported Claude Opus 4.6 as state-of-the-art at 76.0%. Anthropic offered both results as evidence of the model's analysis ability, and "state-of-the-art" describes its standing at that date.